Over two years, a car-wash chain's membership chatbot has had its traces sent to many monitoring tools. The developer switched each one off when it was no longer needed instead of removing it. Seven are live, three are switched off, and she now wants to add one more.

On Claude Platform, each of these is an OpenTelemetry destination, which holds an observability platform's OTLP endpoint and the way to authenticate with it. An organization can have at most 10 destinations, and disabled ones count toward that limit. Her seven enabled and three disabled destinations already fill all 10 slots.

Disabling another one frees nothing. To make room, someone with the admin role opens an unused destination from the OpenTelemetry settings page in the Claude Console, with the **Workspace** filter on **All**, and chooses **Delete** in the **More actions** menu.